A bicycle-sharing company's publishing tool discovers collection IDs by reading them off existing plugins, a trick that fails for a collection with nothing in it yet. Claude Enterprise's Plugins API lists marketplaces (plugin collections) directly, empty ones included, at `GET /v1/organizations/plugin_marketplaces`. The Python SDK fetches further pages automatically:

```python
import anthropic

client = anthropic.Anthropic()

marketplaces = client.organization.plugin_marketplaces.list(owner_type="organization")
for marketplace in marketplaces:
    print(f"{marketplace.id}: {marketplace.name}")

one = client.organization.plugin_marketplaces.retrieve(
    "marketplace_01Lp8uM5qS1yG6tV3aW4kQ7r"
)
```

The ID serves for uploading into the marketplace or filtering the plugin list by it. `retrieve` maps to `GET /v1/organizations/plugin_marketplaces/{marketplace_id}` and returns a single marketplace. Both calls need an Enterprise Admin API key with `read:plugins`. One exception applies: the library marketplace does not appear until something has first been created in it, in claude.ai or through this API.